A developer of a finance-modeling tool wants to open a new agent run preloaded with an old transcript: a system note, an earlier tool output and the user's request. The opening batch fails validation.

In the Claude Managed Agents beta, the `initial_events` field of CreateSession seeds a new session and starts the agent loop, but it accepts just two event types. One is `user.message`. The other is `user.define_outcome`, which describes a goal and carries a required `rubric`. `system.message` is not accepted there, and neither is any tool-result kind, such as `user.custom_tool_result`. Because validation is all-or-nothing, a single disallowed event fails the batch.

A valid body keeps to the permitted types:

```json
{
  "agent": "agent_abc123",
  "environment_id": "env_abc123",
  "initial_events": [
    {
      "type": "user.define_outcome",
      "description": "Build a DCF model in .xlsx",
      "rubric": { "type": "text", "content": "Shows all assumptions." }
    }
  ]
}
```